Halfway through the quarter, Priya, who handles paid advertising for a recruitment agency, faces two questions from her director. Which job titles and which companies show up in the results of their LinkedIn advertising? And can the spending and the audience be adjusted once they know?

Both questions fall within what the LinkedIn Ads by Markifact plugin offers in Claude. Its Claude marketplace listing says that Markifact's LinkedIn Ads MCP, the component the plugin relies on, reports by job title and company, which are the two breakdowns the director asked for. The same listing says the MCP manages budgets, bids and targeting, so Priya can read a report and then ask for changes to how much is spent, what is bid, or who is reached. According to the listing, every change waits for the user's approval, so a new budget or bid stays pending until Priya approves it.